**No Withdraw button on my old Console plugin submission. Just resubmit in the new portal?**

No, don't start a new submission. When a plugin submission made through the earlier Claude Console form shows no **Withdraw** button under **Plugin submissions**, email `directory@anthropic.com` and ask to have it moved to the developer portal for Anthropic's directory (claude.ai/directory/manage). The email replaces a fresh submission.

Check one thing before you write. If you already saved a draft in the developer portal for the same repository and folder, delete that draft first. The withdraw-and-resubmit route applies only to Console submissions that do have a **Withdraw** button.